**What should I dedupe on when merging history with live events in Managed Agents? Timestamps? Content hashes?**

Neither; use `event.id`. With the Python SDK for Claude Managed Agents (beta), build a set of IDs from the history while the new stream is already open, then check each live event against it:

```python
with client.beta.sessions.events.stream(session.id) as stream:
    history = client.beta.sessions.events.list(session.id)
    seen_event_ids = {past_event.id for past_event in history}

    for event in stream:
        if event.type == "event_start" or event.type == "event_delta":
            continue
        if event.id in seen_event_ids:
            continue
        seen_event_ids.add(event.id)
        print(event.type)  # handle the event here
```

The `list` call belongs inside the `with` block, where the stream buffers while the history loads. Every new ID joins the set before the event is handled.